**Q: I add an "elapsed 20s / 60s" line to my Claude agent's messages every turn. The old timestamps pile up and look messy, so I was going to strip them out before each request. Good idea?**

Leave them in. Prompt caching on the Claude API avoids reprocessing a prompt prefix that matches an earlier request, and each old clock is now part of that prefix. Add the new elapsed time only to the newest user message and keep every earlier clock where it is, so the cached prefix still matches on the next request.

The clock is also only a signal, meaning a count the model can see and pace itself to. The model, whether Opus 5.5, Sonnet 5.5 or Haiku 5.5, may not respect it, so define a timeout in your code as well.